A Claude Code corporate launcher, the script named in `CLAUDE_CODE_PROCESS_WRAPPER` (v2.1.208 or later, ignored on Windows), must pass every inherited environment variable through to `exec`. Adding variables, such as injected credentials, is fine, but dropping inherited ones is not. The inherited environment carries the per-session authentication tokens, the model and provider selection, and `CLAUDE_CODE_PROCESS_WRAPPER` itself. A launcher that rebuilds the environment from an allow list therefore breaks the sessions it starts, and `/status` reports a launcher mismatch.